`release_notes`, `manifest_version`, `components`, `display_name`, and `description` make up the set of plugin version fields that a customer-managed encryption key encrypts, in addition to the version's files. This applies to Claude Enterprise organizations that use such a key. For as long as the key is unavailable, Plugins API reads and lists that succeed return each of these five fields as `null`. Fields outside this set keep their usual values in the response. Restoring the key ends the `null` values that the outage caused.